**Q: My migration to `computer_toolset_20260801` passes a basic click test. Which handler changes am I likely to have overlooked?**

Two that a click test may not exercise.

The first is `repeat`. The `key` member of Claude's computer use toolset accepts an optional `repeat` count from 1 to 100. A handler that discards fields it doesn't recognize presses the key a single time when Claude asked for more, so read the value and press that many times.

The second is image size. A screenshot or zoom image larger than the model's image limits isn't downscaled for you; the toolset rejects it. Resize in your application before returning the image, and keep the scale factor, because Claude's coordinates refer to the screenshot it received and still need mapping back to your real screen.